**Q: I'm new to this and working through the Claude Academy course on Claude with Amazon Bedrock. I defined the text editor version string in Python, but where does it go?**

Defining the variable isn't enough; it has to reach the model. In that course, enabling the Text Editor Tool (Claude's built-in tool for viewing, editing and creating files) means changing your chat function in two ways. First, have the function accept the text editor version as a parameter. Second, include that value in the model configuration.

The value depends on your model:

```python
# For Claude 4 and later models
text_editor = "text_editor_20250728"
```

For earlier Claude models, use `text_editor_20250124`. You also still need your own functions to carry out the file operations Claude requests.